**A reviewer called my Anthropic federation rule for GitHub Actions "too broad." It uses `repo:your-org/your-repo:*` and only pushes to main need Claude. Is that fair?**

It is fair. In Workload Identity Federation (WIF), the federation rule decides which workflow runs can trade GitHub's identity token for an Anthropic access token, so it should trust only the runs you intend. Make it as specific as the workload allows. For pushes to main, spell out the full subject:

```json
"subject_prefix": "repo:your-org/your-repo:ref:refs/heads/main"
```

The wildcard form is for one case only: a rule that must match multiple event types from the same repository, where the end of the token's `sub` claim varies among `ref:...`, `environment:...` and `pull_request`. If you ever need that, pair the wildcard with a `claims.ref` constraint.